**Incident review: two services failed on the night we switched to Claude Opus 5.6**

We changed the model ID to `claude-opus-5-6` in two Python services that call the Messages API on the Claude API. Both began returning 400 errors.

*Service 1, the kiosk tester (previously Claude Opus 5).* It drives a screen through computer use, the feature in which Claude sends actions to operate a computer. Its request was:

```python
client.beta.messages.create(
    model="claude-opus-5",
    max_tokens=4096,
    betas=["computer-use-2025-11-24"],
    tools=[{"type": "computer_20251124", "name": "computer",
            "display_width_px": 1024, "display_height_px": 768}],
    messages=messages,
)
```

With the new ID, the error began `'claude-opus-5-6' does not support tool types:` and named `computer_20251124`. Switching to `computer_20250124` would have failed too, because Claude Opus 5.6 rejects every version earlier than `computer_toolset_20260801`. The working request carries no beta header, tool name or display size:

```python
client.messages.create(
    model="claude-opus-5-6",
    max_tokens=4096,
    tools=[{"type": "computer_toolset_20260801"}],
    messages=messages,
)
```

Fixing the request exposed three faults in the agent loop. It ran only the first `tool_use` block, although Claude Opus 5.6 can send several actions in one turn. It looked for the action in `input.action`, but the toolset puts it in each block's `name`. It also didn't echo each block's `toolset_name` on the matching result. We corrected all three.

*Service 2, the report writer (previously Claude Opus 4.6).* A shared wrapper always sent `temperature`, set to its default, and we had assumed that this was harmless. On Claude Opus 5.6, `temperature`, `top_p` and `top_k` can each return a 400 error even at the default value. We removed all three from the wrapper and moved our style guidance into the prompt. Code arriving from Claude Opus 4.5 or 4.1 needs the same removal.